**Command Composition best practices in advanced-workflows.md**

"Command Composition" is one of the best-practice lists in advanced-workflows.md, a reference in the plugin-dev plugin's command-development skill. It covers how Claude Code slash commands should be built so that they can be combined, and it has four items:

1. **Single responsibility**: each command does one thing well.
2. **Composable design**: commands work together easily.
3. **Standard interfaces**: input and output formats are consistent.
4. **Loose coupling**: commands don't depend on each other's internals.